MCP, short for Model Context Protocol, is often explained by comparison with a USB-C port. It gives AI applications one unified way to link AI models with different data sources and tools. Formally, it is an open protocol that standardizes how applications supply context to large language models. AI systems that use MCP can keep context consistent across interactions and reach external resources in a standardized manner. The protocol is not unique to Claude.